Working in Codespaces, a Dev Container, or over SSH puts the Claude Code extension on a remote host and leaves the microphone on the local computer. That split is why speaking prompts is unavailable in VS Code Remote sessions. Outside of them, a user who authenticates with a claude.ai account, exactly as the Claude Code CLI demands, can use voice dictation in the Claude Code VS Code extension.